The message `'url' is not a valid URL` in `claude mcp list` output can come from a blank environment variable. When a Claude Code MCP server entry has the URL `${API_BASE_URL:-https://api.example.com}/mcp` and `API_BASE_URL` holds an empty string, only `/mcp` is left after expansion. Blanking a variable does not bring the default back; unsetting it does. The cause is how `.mcp.json` expansion treats the `${VAR:-default}` form, where an empty string is regarded as a set value and is used in place of the default.